Catching a job that cannot be built as specified before anyone spends time pricing it is the reason for one ordering rule in the claude-for-manufacturing plugin. In its chain from a customer's request for a quote (RFQ) to the finished quote, manufacturability is checked first and the recommendation on whether to bid is made second. This sequence is intentional. So that it survives the handoff from `customer-inquiry-intake` to `quote-build`, the intake form contract places the check's findings next to the recommendation they shaped, in a field named `constraint_violations`.